**I know exactly how my landing page should look. How detailed should I get so Claude Sonnet 5 drops its usual style?**

Be concrete, because Claude Sonnet 5 follows explicit design specs precisely, and that makes a spelled-out alternative a reliable way past its default look. A good spec can name the visual direction, exact hex colors, corner radius, typography, section order and hover transitions. A condensed example:

```text
Cold monochrome atmosphere, pale silver-gray deepening to near-black.
Palette: #E9ECEC, #C9D2D4, #8C9A9E, #44545B, #11171B.
Use 4px corner radius on cards, buttons, inputs, and media frames.
Typography: square, angular sans-serif with wider letter spacing.
Structure: hero, benefit grid, ingredients section, cta.
Buttons: flat, with transition: all 160ms ease out on hover.
```

Swap in your own values for each line.